# Troubleshooting: automated Claude Code runs after 2.1.359

These entries cover behavior that Claude Code 2.1.359 changed on January 5, 2027.

### Old subagent worktrees pile up

**Cause:** `-p` sessions were changed to leave old subagent worktrees behind in an untrusted repository. This applied when the session entered the repository with `cd`, or opened it without `project` or `local` in `--setting-sources`.

**Fix:** If the repository is yours, trust it, and cleanup returns.

### A partial clone cannot download missing objects

**Cause:** A partial clone leaves some git objects to be fetched later. In self-hosted runner sessions without workspace trust, for example under `--trust-workspace false`, git reads began to need git 2.29 or later for that download.

**Fix:** Install git 2.29 or newer on the runner.

### npm logs are absent from `~/.npm/_logs`

**Cause:** On macOS and Linux, that folder stopped being writable by default for sandboxed commands. The release redirected npm's logs to the sandbox's temp folder.

**Fix:** Point any log collection step at the sandbox's temp folder.

### A screen-reading script no longer detects the mode

**Cause:** The mode arrows in the footer switched from ⏵⏵ to ►► on Windows and Linux.

**Fix:** Make the tool accept both forms instead of swapping one for the other.